**One technique, two payloads: late rules and late MCP servers in the Claude Messages API**

Prompt caching rewards requests that grow only at the end. A hit demands that everything up to the cache breakpoint be identical, byte for byte, to a recent request. A `role: "system"` message appended to `messages` respects this: the earlier content is unchanged, and the new message is all that gets processed fresh. On supported models such as `claude-opus-5-6`, the message can carry text or, in beta, a tool change.

**Text payload.** Suppose a support agent, many cached turns into a session, must adopt a new policy or persona. Writing it into the top-level `system` field would force the full history to be reprocessed, so it is appended:

```json
{ "role": "system", "content": "From now on, answer as the scheduling desk." }
```

**Tool payload.** The same agent now needs an MCP connector server. With `inline-tools-2026-09-15` and one `mcp-client` beta header, this message exposes the server's tools and leaves `tools` as it was:

```json
{
  "role": "system",
  "content": [
    {
      "type": "tool_addition",
      "tool": {
        "type": "tool_definition",
        "definition": { "type": "mcp_toolset", "mcp_server_name": "calendar" }
      }
    }
  ]
}
```

The toolset may include `default_config` and `configs`, just as it may in `tools`. It holds no credentials: the URL and `authorization_token` belong to the entry named `calendar` in `mcp_servers`, alongside `"type": "url"`. The MCP connector's data retention terms continue to govern such requests.